`user.interrupt` ends no dynamic workflow run when it is sent to a Claude Managed Agents session at its budget cap. The runs that were open have already been paused by the budget, each with a `workflow_run.status_idle` event, and the interrupt leaves them that way. They remain open, and a run that resumes after the budget is raised or removed emits `workflow_run.status_running`.